Caption voice drift is a failure mode named by the social-content-engine skill in Anthropic's small-business plugin. The skill warns that when 12–20 captions are drafted in one pass, the early ones follow the voice markers in the brief while later ones tend to slip into generic marketing copy, and owners notice immediately. In its example, Post 1 reads "Our handmade candles are the perfect summer gift 🌿", matching a "warm, conversational" brief, while Post 10 reads "Elevate your ambiance with our artisanal fragrance collection."